**Decision Guide: Which Market Researcher Component Fits the Request?**

The Market Researcher plugin in the Claude marketplace bundles six components: competitive-analysis, comps-analysis, idea-generation, pptx-author, sector-overview and market-researcher. This guide covers three situations and the component that the plugin's listing ties to each.

**The user asks for a competitive landscape.** This is the stated trigger for competitive-analysis, a framework for building competitive landscape decks. It covers market positioning, competitor deep-dives, comparative analysis and strategic synthesis.

**The user is looking for new investment ideas.** The component for this is idea-generation, which screens stocks systematically and sources ideas. Quantitative screens, thematic research and pattern recognition are combined to surface new ideas on both the long side and the short side.

**A slide file is needed and no Office app is open.** The pptx-author component is meant for managed-agent sessions in that condition. It works headless, which here means that it produces a .pptx file on disk instead of driving a live PowerPoint document.

Both competitive-analysis and pptx-author relate to slides, but they answer different questions. The description of competitive-analysis concerns what a competitive landscape deck contains. The description of pptx-author concerns how a presentation file gets made in a managed-agent session with no open Office app. A request about rival companies points to the first, and the absence of a live PowerPoint document points to the second.